`outputSchema` is the JSON Schema that a Model Context Protocol (MCP) tool declares for its structured result. In the TypeScript SDK reference implementation of SEP-2106, an MCP proposal created on 2026-01-06 with Final status, it can be any valid JSON Schema object. The schema may describe arrays, primitives, objects or compositions, whereas it was previously restricted to `type: "object"` with only `properties` and `required`. A server whose tool then returns an array or primitive in `structuredContent`, the result field, must also emit a `TextContent` block holding the serialized JSON so that older clients still work.